A platform engineer is told that "infra is slow" and that a teammate's pipeline is frozen. Before acting she wants to know what frozen means and whether other pipelines suffer too.

The time chart in Anthropic's claude-tag-oncall plugin sorts one subject's time into buckets, and its charts reference demands specifics. "Stuck" needs a stated threshold: no progress in the layer's own source for far longer than its typical step.

For the largest bucket and for every problem, the mechanism is named in that layer's own units. Service time is given in requests/s or ms per request, a download or clone in bytes, and a retry loop as attempts × timeout.

When a problem is attributed to infra, Claude must say whether it is specific to this subject or fleet-wide, with at least one comparison sample. That comparison tells the engineer how widely to look.